**`inferenceBedrockAwsDir`**

`inferenceBedrockAwsDir` points Claude Desktop on 3P (Claude Desktop set up for third-party inference) at the folder that holds the AWS config and credentials files. Its label is **AWS config directory**, its type is string, and it has been available since version 1.2581.0. When no bearer token is set, the default is `~/.aws`. The Bedrock Mantle provider ignores the key, as only the region, bearer token and base URL among the `inferenceBedrock*` keys apply there.